The agent in riv2025-long-horizon-coding-agent-demo, an archived Anthropic repository, needs a way to learn what the CI/CD pipeline has deployed with CDK, and the SSM parameter that links the two is called `deploy-state`. It also needs an incentive to move through a long build. That comes from giving every phase a clear deliverable that unlocks the one after it, an arrangement found in `prompts/system_prompt.txt` and named "phase completion" in the repository's ONBOARDING.md.